A user might ask an AI agent to change a STEP file into STL, or an IGES file into glTF/GLB. Requests of this kind, which start from STEP, IGES or BREP and end in STL, OBJ, 3MF, glTF/GLB, FBX, PLY or another format, are a stated use case on the Claude marketplace listing for the 3D CAD Converter plugin. The component described as meant for them is contenta-cad.